**Get Messages Usage Report: endpoint and URL**

Get Messages Usage Report is a `GET` endpoint of the Claude API that returns an organization's Messages API usage, aggregated into time buckets. Its path is `/v1/organizations/usage_report/messages`, so the full address on Anthropic's API host is:

```
https://api.anthropic.com/v1/organizations/usage_report/messages
```

The endpoint belongs to the legacy Usage and Cost API. Anyone building a new integration should call `GET /v1/organizations/analytics/usage`, which is part of the Usage and Cost Analytics API.